**`null` in a project tags update**

Setting a tag key to `null` (`None` in the Python SDK) in an update request removes that tag from a claude.ai project. A tag key is a reporting category such as `team`. The call is part of the beta Admin API for Claude Enterprise project tags.

```python
client = anthropic.Anthropic()

project_tags = client.beta.organization.apps.projects.tags.update(
    "claude_proj_01KGp4eZNug9ri4kE35RSppq",
    tags={"team": None},
)
```

The response holds the tags that are left. If the tag key or the value is archived, you can't set the removed tag again.